An editor at a fact-checking desk unlocks the archive lookup for the newsroom's Claude Opus 5 assistant while it is still working through a long check. The app tries to hand over the new tool immediately, but the last `assistant` turn is paused: it ends in a server tool result. The Messages API does not accept the change there.

The app is using mid-conversation tool changes, a beta capability that alters the available tools through `tool_addition` and `tool_removal` blocks in a `role: "system"` message while keeping the cached prefix intact. Those two block types cannot directly follow a paused turn. At that position a `system` message may hold `text` blocks only.

The working order has two steps. First resume the paused turn. Then send the `tool_addition` block for the archive lookup in the next `system` message. Taking a tool away with `tool_removal` follows the same order.